In the Claude API, dynamic filtering means that Claude writes code, executes it, and uses it to filter web search results before they reach the context window. The gains are improved accuracy and token efficiency. Two requirements apply: the model must be Claude 4.6 or later (Fable and Mythos models are included), and the tool version must be `web_search_20260209`, `web_fetch_20260209` or newer.

```json
{ "type": "web_search_20260318", "name": "web_search" }
```